**Credential endpoints and domain endpoints in the Claude Tag API**

Credential endpoints and domain endpoints are two groups within the Claude Tag API, the beta that Claude Enterprise organizations use to manage Claude in Slack. Credentials have types and limits. Domains have match fields and limits. The two groups line up with parts of a Claude Tag Bundle, a named set of access to an organization's tools: the API can change a Bundle's service credentials and its allowed or blocked domains.